**First week working with the Claude API, and "tokens" come up constantly. What are they, and what happens to my text once Claude gets it?**

Tokens are the smallest individual units that a language model works with. One token may correspond to a whole word, a piece of a word (a subword), a single character, or, in the case of Unicode, even a byte. Your text arrives as a series of characters. When Claude is given that text to evaluate, the characters are encoded into a series of tokens, and that token sequence is what the model processes. How many characters go into one token is not fixed for Claude; it depends on the model and the language.